A code-review startup wants to offer Claude Opus 5.6 to all the engineering teams that subscribe to it. It serves Claude through Amazon Bedrock, and only a few subscribers have signed up to keep retained data in customer-controlled storage. The launch checklist needs an entry for everyone else.

Those few subscribers use Enterprise Frontier Safeguards (EFS), each isolated in a Bedrock project. The rest are end customers without EFS. To serve them Claude Opus 5.6 or Claude Fable models, the platform must set the retention mode of its AWS account to `aws_review`:

```bash
aws bedrock put-account-data-retention --mode aws_review --region us-east-1
```

This setting belongs to the platform's account and is needed in each Region the startup uses. Non-EFS teams have no project. Amazon stores and reviews their requests if those requests are retained.